Two services at a hotel chain send the same `top_k` value to the Claude API, yet only the one that drafts replies to guest reviews fails with a 400 error. The on-call developer needs a way to tell why.

Start with the API version. Under version `2026-10-21`, the parameters `temperature`, `top_p` and `top_k` are removed, so including one of them returns a 400 error whichever model is called. If the request uses an earlier version, two conditions must both hold for the 400 error: the parameter has a non-default value, and the model is Claude 4.7 or later or Claude Mythos Preview.

In her case both services use an earlier version, and only the review service was moved to a Claude 4.7 or later model. The recommended fix is to drop `top_k` from the request and describe the desired reply style through prompting.